`CLAUDE_CODE_SESSION_ACCESS_TOKEN` holds the session access token in the environment of the `post-session` hook, the lifecycle script a Claude Code self-hosted runner executes after the Claude Code child exits. The hook uses it for session-scoped API calls. Behind a self-hosted Agent Proxy, register the runner directly if the hook needs to verify the token, exchange it, or send it to the Anthropic API directly. Self-hosted environments are in public beta on Team and Enterprise plans.